**Writing our observability plan for Managed Agents: is one OpenTelemetry setup enough?**

*I'm drafting the design doc and would like one line saying "enable tracing." Can I get away with that?*

Plan for two lines, because OpenTelemetry coverage of Managed Agents is divided between two kinds of tracing. Anthropic SDK tracing runs inside your application and records the requests your code sends, for example the events you send to a session. API tracing covers the session itself and what the agent does in it, such as model requests and the tools that the API runs.

Some tool spans come from the SDK side too. The Python, TypeScript, and Go SDKs trace each tool run by their session tool runner, and their environment worker traces the tools it runs in a self-hosted sandbox.